`Cross-matter context` is a setting in the practice-level CLAUDE.md, the practice profile used by the ip-legal plugin in Anthropic's claude-for-legal repository. It governs whether the plugin's matter-workspace skill, which keeps each client's or engagement's context in its own workspace, may read across matters. The skill states that it never does so unless this setting is `on`.